"Workspace with EFS on" and "linked workspace" name the two routes for a customer who has Enterprise Frontier Safeguards (EFS) through a platform on Claude Platform. The first carries requests for customers whose bucket the platform holds. The second belongs to a customer and carries requests when that customer holds their own bucket. On either route, the Claude API request includes the customer's user profile ID in the `anthropic-user-profile-id` header.